Step 2b of the Intake & Assessment subskill, part of the Prior Authorization Review skill in Anthropic's anthropics/healthcare repository, covers validation of CPT/HCPCS procedure codes. Claude is instructed to work sequentially, using the WebFetch tool to check each code against the CMS Fee Schedule. No MCP connector is available for this step, unlike provider verification or ICD-10 diagnosis validation. The check is still required, and skipping it appears among the subskill's common mistakes to avoid.